**Sorting routes into CloudTrail event types**

*Claude Platform on AWS. Which calls are Management events, which are Data events?*

Management events, CloudTrail's category for control-plane operations, include calls to these routes:

- `/v1/organizations/workspaces`
- `/v1/organizations/external_keys`
- `/v1/organizations/telemetry_destinations`
- `/v1/compliance/`

Vault, webhook and rate limit increase request actions are Management events as well.

Data events, the category for high-volume data-plane operations, include calls to `/v1/messages`, `/v1/messages/batches`, `/v1/models`, `/v1/files`, `/v1/skills`, `/v1/user_profiles`, `/v1/agents` and `/v1/sessions`.

Don't read the `/v1/organizations/` prefix as a rule. The usage and cost actions, `ListAccountUsage` for `GET /v1/organizations/analytics/usage` and `ListAccountCost` for `GET /v1/organizations/analytics/cost`, sit under that prefix and are classified as Data events.